**Is a short summary of my error enough for Claude Code?**

My build throws a long stack trace. I usually just type something like "there's a type error in the auth code" to keep things short. Fine?

**Answer:** Paste the whole stack trace exactly as it appeared, without paraphrasing it. The details a summary drops are the ones Claude Code relies on: the exact filename, the line number and the wording of the message. With those in the prompt, Claude can get to the right spot in your codebase quickly. Your one-line description names a general area but leaves out all three, so copy the trace verbatim and put your request alongside it.